A cache that worked on the day a Claude app was set up may not survive later edits. Keeping it working means verifying it after every change, being familiar with the pattern that a healthy loop leaves in the usage fields, and identifying exactly what invalidated the cache whenever reads decline. Those three habits are the key practices of Claude prompt caching, and they apply throughout a cost-reduction search.